A freelance social media consultant is writing a list of her tools for a new client and wants to state exactly what her Threads add-on for Claude contains, piece by piece.

The plugin is Threads Insights - Automations.app, and it includes six skills:

- `threads-account-audit` reviews an authorized account's organic analytics.
- `threads-api-readiness` prepares or troubleshoots authorized Threads API analytics access.
- `threads-audience-demographics` interprets available aggregate audience locations or demographic breakdowns.
- `threads-content-experiments` designs a bounded organic test.
- `threads-conversation-quality` assesses whether Threads generated meaningful conversation.
- `threads-discovery-sources` explains where users discovered content when native Insights shows a source breakdown.

She copies those six names into her list and credits Automations.app as the maker of the plugin, which is listed in the Claude marketplace.